A legal operations lead, Sunita, keeps learning too late that an agreement is about to lapse or that sales has pushed a deal to the point where lawyers are needed. Two of the sources in the daily brief speak to this. `/brief daily` belongs to the `/brief` skill in the legal plugin of Anthropic's anthropics/knowledge-work-plugins repository.

If the CLM (contract lifecycle management system) is connected, the skill tells Claude to check it for contracts awaiting review or signature, expiration dates approaching in the next 30 days, and newly executed agreements. If the CRM (customer relationship management system) is connected, Claude is to check it for deals moving to stages that require legal involvement and for new opportunities flagged for legal review. Sunita needs both systems connected to get both sets of items.